The `name` of a managed MCP server, an administrator-deployed connector in Claude Desktop on 3P, should change only after every user has opened Claude Desktop 20.24353.0 or later once. When the server's `url` is changing too, the two edits go out separately: the second waits until every user has opened Claude Desktop with the first. Skipping these waits can make tools that a user turned off or blocked for that server available to Claude again.